Jonas, a technical writer, keeps his Claude plugins, which are packages of skills, connectors, commands and agents, in a private GitLab repository. He wants them to show up in claude.ai and wonders whether his Git host will do.

The feature is a plugin marketplace, a Git repository that contains plugins, added at claude.ai/customize/plugins with **Add > Add marketplace**. For a marketplace that a user adds himself, GitHub and GitHub Enterprise repositories work, and so do public GitLab and Bitbucket repositories. A private GitLab repository isn't among those, so Jonas can make it public or move it to GitHub, where a private repository works once he connects his GitHub account and gives the Claude GitHub App access.

Plugins that an organization distributes from its own repositories take another path: they come through organization settings instead.